Tax season is four months away, and the founder of a bookkeeping assistant wants a promise that the Claude API will have room for her traffic in April. A friend at another company mentioned paying for reserved throughput, so she goes looking for the checkout button.

What the friend holds is a Priority Tier capacity commitment, under which the Claude API prioritizes requests over all others. Anthropic no longer offers these commitments for purchase, and service tiers are legacy. The friend's organization can keep using Priority Tier through its contract end date because its commitment already exists.

For the founder, the route to guaranteed capacity is to contact sales at https://claude.com/contact-sales. Meanwhile her requests run on the Standard tier, the default for all API requests, which offers best-effort availability.